CMEK (customer-managed encryption keys) is a lasting choice for a Claude workspace or organization. Once it uses a key, it can't switch to a different key or go back to having none. On Claude Platform, you can create a new workspace with a different key, or with no key, and move your traffic to it. On Claude Enterprise, there's no way to change keys or stop using CMEK within the organization.